**I'm writing a client-side type for listener alerts. What exactly is in the payload, and can I count on the email details being there?**

Don't count on them, because `email` is optional. In the email-agent demo (anthropics/claude-agent-sdk-demos, TypeScript), a listener is an event-driven script, and the WebSocket message sent when one is triggered has the type `listener_notification` and this shape:

```typescript
{
  type: "listener_notification",
  listenerId: string,
  listenerName: string,
  priority: "low" | "normal" | "high",
  message: string,
  email?: {
    id: string,
    from: string,
    subject: string
  },
  timestamp: string
}
```

All the other fields are required. `priority` takes only those three values, and `timestamp` is a string. Check that `email` exists before reading its `id`, `from` or `subject`.